**Q: My coworker had Claude Tag chart our channel's requests by week, but I'd like to see it sliced another way. Does she have to be the one to ask, since it was her prompt?**

She doesn't. Once Claude Tag has posted a chart in a Slack thread, anyone in that thread can ask for a different cut of the same data. Say her original message was:

```text
@Claude chart the volume of requests in this channel by week, and how long each waited for a first reply.
```

You can ask in that thread for the view you want, for instance by month rather than by week. This chart is built from channel history, so it needs no connection.